`--split-pages` is a qpdf option for dividing a PDF. According to the pdf skill's REFERENCE.md in Anthropic's anthropics/skills repository, the command below splits a PDF into groups of pages. The example sets the option's value to 3, reads `input.pdf`, and supplies `output_group_%02d.pdf` as the output name. It is listed among qpdf's complex page manipulation commands.

```bash
qpdf --split-pages=3 input.pdf output_group_%02d.pdf
```